**The `(toolUse, _) => { ... }` form of `Run` in C#**

`Run`, on a `BetaRunnableTool`, is written as `(toolUse, _) => { ... }` in the documented pattern for the Claude C# SDK's tool runner, a beta helper that executes tools on request. It is not given a typed input object. Arguments are fetched by key from `toolUse.Input` and converted with `.GetString()` or `.GetDouble()`, and the string result leaves through `Task.FromResult<BetaToolResultBlockParamContent>(...)`.

```csharp
Run = (toolUse, _) =>
{
    var a = toolUse.Input["a"].GetDouble();
    var b = toolUse.Input["b"].GetDouble();
    return Task.FromResult<BetaToolResultBlockParamContent>($"{a + b}");
},
```